**`client.beta().files()` in the Anthropic Rust SDK**

`client.beta().files()` is the beta files client of the Anthropic Rust SDK, with five methods. `upload(FileUploadParams)` sends `POST /v1/files` and `retrieve_metadata(FileRetrieveMetadataParams)` sends `GET /v1/files/{file_id}`; both return `BetaFileMetadata`. `list(FileListParams)` calls `GET /v1/files` and returns `Page<BetaFileMetadata>`. `download(FileDownloadParams)` calls `GET /v1/files/{file_id}/content` and returns `ByteStream`. `delete(FileDeleteParams)` calls `DELETE /v1/files/{file_id}` and returns `BetaDeletedFile`. The types are those obtained by awaiting each call.

```rust
// params: FileUploadParams
client.beta().files().upload(params).await
// returns BetaFileMetadata
```